The error `workspace_policy_violation` signals a conflict with your organization's policy during an Admin API detach in Enterprise Frontier Safeguards (EFS, in beta). A detach sets a workspace's storage fields to type `internal` so that it stops using your customer-owned bucket. The request can return this error in two situations: the policy requires customer-owned storage, or the policy requires Anthropic Human Review to be off. In either case, change the policy first and detach afterward.